**Code review: the chunking step for meta-summarization with Claude**

*Change under review:* Python code taken from the Claude Cookbook summarization guide, for summarizing a set of related sublease agreements.

```python
def chunk_text(text, chunk_size=2000):
    return [text[i : i + chunk_size] for i in range(0, len(text), chunk_size)]

def summarize_long_document(text, max_tokens=8192):
    chunks = chunk_text(text)
```

**Does the technique fit?** Yes. Meta-summarization is recommended when there are many documents to cover, such as a stack belonging to the same client, or when one document runs very long. This change concatenates three related agreements (`text = document1 + document2 + document3`), which matches the first case.

**Units.** The two numbers measure different things. `chunk_size=2000` slices a Python string, so it counts characters. `max_tokens=8192` is meant for the calls to Claude and plays no part in how the input is divided.

**Default size.** `summarize_long_document` calls `chunk_text(text)` as its first step without a second argument, so every slice is 2,000 characters apart from a possibly shorter last one. A different size requires passing `chunk_size` in that call.

**Boundaries.** The cuts fall at fixed offsets, and the slices don't overlap. The function does not look at sentences or clauses, so a cut can land in the middle of either.

**Remaining work.** Chunking is only the first of three stages. Each chunk must then be summarized separately, and those summaries must be combined into a single meta-summary of the entire text. The Cookbook version uses `claude-haiku-5-5` for the per-chunk summaries and `claude-sonnet-5-5` for the final one. Please add both stages before merging.